**Q: I'm reading through the email-agent demo in anthropics/claude-agent-sdk-demos. I assumed only actions could change dashboard data, and that listeners were limited to things like labeling mail. Is that right?**

Not under the demo's UI State and Components Specification. It proposes adding a `uiState` object to the TypeScript `ListenerContext`, the context object passed to a listener's handler. A listener is a script tied to an event such as `email_received`. With `uiState`, it can read and write UI state, meaning persistent, structured data such as expenses, packages or tasks that is stored in the database and rendered by React components.

The operations match the ones `ActionContext` gives to actions. An `add_expense` action and a listener that extracts receipts from incoming mail can therefore both update the same `financial_dashboard` state.